A developer whose client-side tool returns a document may want Claude to be able to cite that document. The Claude API has allowed this since September 3, 2025, the date when Anthropic added support for citable documents in client-side tool results. The capability belongs to the handling of tool calls, where the tool's result goes back to Claude.